**Q: I keep my data in PlanetScale and I've just started using Claude. Is there something that lets Claude reach my databases, or do I have to keep pasting things into the chat?**

Yes, the Claude marketplace lists a PlanetScale connector at claude.com/marketplace/plugins/planetscale-connector. Its listing describes it as "Authenticated access to your Postgres and MySQL DB's", so both of those database types are covered. The page has an "Add to Claude" link, which opens in a new tab. According to the listing, the connector gives access to your PlanetScale organizations, databases, branches, schema, and Insights data. It does this through 15 named tools, among them `planetscale_list_databases`, `planetscale_get_branch_schema` and `planetscale_execute_read_query`.